Adding a Claude helper to a PHP recipe site, a developer has two functions to expose: one sums ingredient weights and yields a number, and the other yields an associative array of nutrition values. The question is how arguments arrive and what shape the answers need. In the Anthropic PHP SDK's beta tool runner, which executes tools at Claude's request, a `BetaRunnableTool` has a `run` closure that can accept the input as an array and return a string.

Numbers are cast to a string, and structured data goes through `json_encode`. These two closures are each suitable as a `run` value:

```php
$sum = fn (array $input): string => (string) ($input['a'] + $input['b']);

$nutrition = fn (array $input): string => json_encode([
    'calories' => 210,
    'protein' => '9g',
]);
```

Array keys such as `a` and `b` match the properties in the tool's `input_schema`. A returned string becomes one text content block.